After pushing a new configuration to every laptop, a help desk lead named Farid got tickets from the warehouse team: their Claude Desktop showed no GitHub connector, although the head office had it. On one warehouse laptop, the server wasn't offered in the setup menu either.

Those laptops most likely run an older app. In Claude Desktop on third-party (3P) deployments, built-in servers are MCP servers bundled with the app, so each requires a Claude Desktop version that includes it. An older version shows three symptoms: the server is missing from the **Add server** menu, **Test this connection** reports that it is not included, and a deployed `managedMcpServers` entry is dropped. Farid can confirm by running **Test this connection** on an affected machine. The fix is to upgrade Claude Desktop there.